If a detail appeared only in an earlier thinking block and is absent from a compaction summary, a custom summarization prompt can be the cause. Given one, Claude Opus 5.6 and 5.5, Claude Sonnet 5.6 and 5.5, Claude Haiku 5.5, Claude Fable 5.2 and 5.1, and Claude Mythos 5.2 and 5.1 work only from the visible conversation. An application whose summaries depend on such details should stay with the default prompt, leaving `instructions` unset on the `compact_20260112` edit that enables beta threshold compaction in the Messages API.